**Save: retrying a CMEK attach on Claude Platform on AWS**

**Save** is the button to click again once you have corrected whatever made a customer-managed encryption key (CMEK) fail to attach on Claude Platform on AWS. This platform has no **Verify** step, so you cannot run that check on the key ahead of time. The attach is where a faulty key first reveals itself, and the retry cycle is to find the cause, fix it, and click **Save** once more.